By default, Claude Code's `claude_code.managed_settings_resolved` OpenTelemetry event (v2.1.274 or later) omits the settings themselves and reports only the managed sources and the state of the policy helper. To also receive a redacted copy (`managed_settings.settings`) and a digest (`managed_settings.resolved_sha256`), turn on one variable. Project and local settings can't enable it, since a cloned repository is able to write them. It works from the launch environment or from the `env` block of managed settings, user settings or `--settings`, and the variable is `OTEL_LOG_MANAGED_SETTINGS`:

```bash
export OTEL_LOG_MANAGED_SETTINGS=1
```